Running employee interviews from Claude means creating campaigns (topic-based groups of interviews), adding participants, tracking progress, and pausing or resuming. The matching tool names in the Ontora connector are `create_campaign`, `add_contacts`, `get_progress`, `pause_campaign` and `resume_campaign`. Other campaign and participant tools on Ontora's Claude marketplace page are `find_participants`, `get_campaign`, `list_campaigns`, `list_campaign_conversations`, `get_campaign_coverage` and `get_interview_guide`.